Priya works on a game whose repository is so large that she cloned it without downloading everything. She wonders whether Claude Code can still upload it for review from her Linux laptop.

Her copy is a partial clone, made with git's `--filter` option, and Claude Code 2.1.285 changed how `/ultrareview` uploads treat those on macOS and Linux. The outcome depends on the git version:

- On git 2.31 or newer, a partial clone is sent as a working-tree snapshot. Earlier releases fell back or refused when git's version looked too old.
- On older git versions, a partial clone that is missing some of its working tree's files is refused instead of having those files fetched.

A clone made without `--filter` uploads. If Priya's git is 2.31 or later, her partial clone goes up as a snapshot of the working tree.